**My Inference hooks handler can't find `messages` on uploads. Can I use `session_id` to authorize them instead?**

File frames have a different shape. They belong to file checks, a beta part of Inference hooks (Claude Enterprise only), and reach your AI security server only when **Check files** is on. A frame with `type: "file"` carries a `file` object and has neither `messages` nor `model`, so branch on `type` before reading those fields.

Leave `session_id` out of your rules. In a file frame it is simply the conversation identifier supplied by the app, or `null` when no session exists. The value doesn't prove that the conversation is real, and it doesn't prove that the uploading member owns it.